Clicking **Verify** next to a key in the Claude Console's **Encryption keys** list checks a customer-managed encryption key (CMEK) that you have just added on Claude Platform. A passing check displays **Connected**. A failing one displays **Connection failed**. For a Google Cloud KMS key, one cause of failure is a missing organization label, `anthropic-org-<ORGANIZATION_UUID>` set to `true`, with the Anthropic organization ID in lowercase.